# Questions a Designer Might Ask About Webflow MCP

**How is a design request made?**
It is made in plain language. With Webflow MCP, which connects Claude directly to Webflow, the designer describes the desired result and the agent makes the change.

**Where does the change happen?**
The agent makes it in the designer's actual Webflow site.

**Does the agent use the existing design system?**
Yes. The Webflow listing on the Claude marketplace says the agent works "from the design system, content, and data already there."

**What design and build tasks are covered?**
The listing names three. Claude can create responsive pages, it can build reusable components, and it can manage variables.

**What is a variable in this context?**
Variables are what hold a Webflow site's colors, fonts and spacing.

**Which tool names will a designer recognize?**
The plugin's tool list includes several names that use design vocabulary. The word "component" appears in `data_component_builder` and `data_component_tool`, and "element" appears in `data_element_builder` and `data_element_tool`. A third name ending in `_builder` is `data_whtml_builder`. The list also contains `data_style_tool`, `data_variable_tool` and `data_fonts_tool`, along with `data_pages_tool` and `data_assets_tool`.